An engineering firm uses Claude to propose settings for a fluid simulation. The true test of a proposal is running the simulation, which takes hours of compute per case, so the developer instead checks whether Claude follows the firm's setup checklist. She wants to tune the prompt over ten rounds without paying for ten full simulation batches.

The `/claude-api hillclimb` flow, which improves a Claude-powered app through repeated runs of a fixed eval, permits this kind of stand-in. Her checklist score is a behavioral proxy: a measured behavior used in place of a real outcome that is too expensive to measure every round.

Two conditions come with it. The substitution is stated up front, so everyone knows the round-by-round score tracks checklist compliance. Then, at the end, the winning version is run once on the real eval, which in her case is the full simulation.